For a model to understand why an instruction matters, the instruction can be reframed with its reasoning spelled out. That is the recommended response, where it is possible, when a skill draft starts to contain all-caps ALWAYS or NEVER or leans on very rigid structures. Explaining is characterized as more humane, more powerful and more effective. The warning signs themselves are called a "yellow flag" by skill-creator, the skill in Anthropic's claude-plugins-official GitHub repository that guides Claude through creating and improving skills.